**What's in skill-creator's `agents/` folder?**

The `agents/` directory holds instructions for specialized subagents. Skill-creator is the skill in Anthropic's claude-plugins-official GitHub repository that creates, improves and measures other skills, and its SKILL.md lists three files in that directory:

- `agents/grader.md`, on evaluating assertions against outputs
- `agents/comparator.md`, on blind A/B comparison between two outputs
- `agents/analyzer.md`, on analyzing why one version beat another

The skill also tells Claude when to open them: "Read them when you need to spawn the relevant subagent." The reading is tied to the job at hand, so Claude turns to `agents/grader.md` when it needs a subagent for grading and to `agents/comparator.md` when it needs one for a blind comparison.